**What did the teams in Anthropic's "How to evaluate new models" article have in common?**

Anthropic names four practices shared by the six teams it studied (Optiver, Rogo, Deloitte, Walleye Capital, Factory, and Box):

1. They build their evals, meaning their tests of a model, from real work.
2. They run every effort setting, the setting that determines how much a model reasons, checks, and explores before answering.
3. They score speed, cost, and consistency next to accuracy.
4. They keep checking the eval itself.

These are the "four best practices" in the article's full title, "How to evaluate new models: four best practices from six teams."